Registering a customer's bucket together with their user profile ID can fail for a platform that offers Enterprise Frontier Safeguards (EFS) on Claude Platform. One such failure calls for the platform's Anthropic account team, and the platform must not send the registration again with the ID removed. That failure is reported as `grant_required`.